**Retrieved the profile by ID, yet the ZDR status is missing**

*A developer writes:* My client attaches a `user-profiles-` beta to every Claude API call, just to be safe. When I retrieve an end customer's user profile, I see no zero data retention (ZDR) approval status. Isn't sending the beta harmless?

*Answer:* Not for this check. Some betas whose names start with `user-profiles-` leave the status out of the response, so send none of them when you check whether Anthropic approved an end customer's ZDR application. In Python, the call needs only the ID:

```python
client = anthropic.Anthropic()

profile = client.user_profiles.retrieve(profile_id)

print(profile.programs)
```

If the status is still absent without the beta, treat the customer as unapproved and keep their requests in your workspace with 30-day retention.